**I built a chatbot for Zoom Team Chat and my server gets nothing at all when people use it. Is there a short list of things to look at first?**

There is one in the Team Chat troubleshooting guide of the partner-built Zoom plugin for Claude, kept in Anthropic's knowledge-work-plugins repository. For a Zoom Chatbot API integration whose webhooks (the event deliveries sent to your endpoint) never arrive, the guide names three checks. First, make sure your endpoint is publicly reachable over HTTPS. Second, confirm that the correct app and account is installed and subscribed. Third, go through the verification settings, which the guide lists as the secret token and the validation flow.